**When Claude Code doesn't use a self-hosted runner's model access**

Claude Code can report that it is not drawing on the model access belonging to a self-hosted runner. The exact text is:

```text
Not using the self-hosted runner's model access
```

Two names are worth knowing for this case, since the message relates to each. One is a flag, `--nested-model-access`. The other is a setting, `allowNestedModelAccessUnderForceLogin`.